**Q: Reviewing a design for Claude Managed Agents. Which objects hold configuration, and which one does the work?**

Two are configuration and one is execution. In Claude Managed Agents (beta):

- The **agent** describes what runs: the model, system prompt, tools, MCP servers and skills.
- The **environment** describes where it runs: an Anthropic-managed cloud sandbox or a self-hosted sandbox on your own infrastructure.
- The **session** is the live part. It is a running agent instance within an environment that performs a specific task and generates outputs.

As a test for the design, a choice of model belongs to the agent, a choice of sandbox belongs to the environment, and "fix this failing build" is the task that a session performs. A session references the agent and the environment when you launch it.